# The three gateway formats of the Claude Office add-ins

Claude for M365 (the Claude add-ins for Excel, PowerPoint, Word and Outlook) can reach Claude through an LLM gateway, a service such as LiteLLM, Portkey or Kong that routes an organization's requests to its chosen provider. The add-ins support the same three API formats as Claude Code: `anthropic`, `bedrock` and `vertex`. The IT team names the gateway's format with `gateway_api_format` in the add-in manifest, and `anthropic` is the default.

The format decides which endpoints the gateway has to expose.

| Format | Required endpoint | Purpose |
| - | - | - |
| `anthropic` | `POST /v1/messages` | Sends messages to Claude, streaming or non-streaming |
| `anthropic` | `GET /v1/models` | Lists available models |
| `bedrock` | `POST /model/{model-id}/invoke` | Complete response |
| `bedrock` | `POST /model/{model-id}/invoke-with-response-stream` | Streaming response |
| `vertex` | `POST /projects/{project}/locations/{region}/publishers/anthropic/models/{model-id}:rawPredict` | Complete response |
| `vertex` | The same path ending in `:streamRawPredict` | Streaming response |

One path handles both response modes in the `anthropic` format. The other two formats are native pass-throughs with a separate path for each mode. For `bedrock`, the gateway passes through Bedrock's `InvokeModel`, and `gateway_url` must point at the pass-through prefix, as in `https://litellm.example.com/bedrock`.

The format also decides where the API version travels. An `anthropic` gateway receives it in the `anthropic-version` request header and must forward that header to the upstream provider. With `bedrock` and `vertex`, the SDK puts a field named `anthropic_version` in the request body instead, and the gateway must preserve it there. A gateway that drops the header or the field may leave users with reduced functionality or an add-in that does not work.